**Code review: a team setup script for building MCP Apps**

A team whose members use Cursor, Goose and Gemini CLI is about to build an MCP App, an interactive UI application for the Model Context Protocol. A teammate proposes this macOS/Linux script for everyone:

```bash
git clone https://github.com/modelcontextprotocol/ext-apps.git
cp -r ext-apps/plugins/mcp-apps/skills/create-mcp-app ~/.claude/skills/create-mcp-app
```

**Approach: approved.** An AI coding agent equipped with the `create-mcp-app` skill is the fastest way to create an MCP App, since it can scaffold the complete project. Manual project setup remains the alternative for anyone not using an agent.

**Destination: needs a change.** The path `~/.claude/skills/` is the Claude Code directory, and this team's agents each have their own. Cursor uses `~/.cursor/skills/`, Gemini CLI uses `~/.gemini/skills/`, and Goose uses `~/.config/goose/skills/`, which sits under `.config` and so differs in shape from the others. For future members, VS Code and GitHub Copilot share `~/.copilot/skills/`, Cline has `~/.cline/skills/`, and Codex has `~/.codex/skills/`. Windows users find the same paths under `%USERPROFILE%`, such as `%USERPROFILE%\.cursor\skills\`. These are not all the agents that may support skills, and an unlisted agent may keep them elsewhere, so its documentation should be checked.

**Suggested replacement.** The Vercel Skills CLI installs skills across different AI coding agents, which matches a mixed team:

```bash
npx skills add modelcontextprotocol/ext-apps
```

**Missing prerequisite.** Add a note that building an MCP App needs Node.js 20 or higher.